The catalog refresh in Anthropic's `seo-ai-visibility` skill, from the Small Business plugin, sets pass conditions for image alt text and for SEO fields. Alt text passes when every image has it and it describes the image; the product title copied into the field does not count. The SEO title and description pass when four things hold: they are present, they are unique, they stay under the length limits, and they are distinct from the product title.